The message `run init first` appears when an operations engineer at a car-sharing service tries to refresh the certificate on the link between Claude and the fleet database. Repeating the command gives the same output.

On a Claude Enterprise MCP tunnel, the server certificate renewal can ask for setup to run. It does so with either `run init first` or `setup did not finish the change to a new CA`, where CA means certificate authority. The fix depends on who created the CA:

- **The setup component created it:** Run setup with a new token.
- **The team created it:** Run setup again, which needs no token.

After setup, the engineer runs the renewal again. If setup issued a new certificate, the renewal skips, which is the expected behavior. For a research preview tunnel, these steps apply only on release 3.0.0 or later.